**I'm on the Go SDK. After a `deployment_run.succeeded` webhook, how do I find the session that run created?**

Fetch the deployment run and read `SessionID`. In Claude Managed Agents webhooks (beta), `deployment_run.succeeded` means a scheduled run created its session, and the run object holds that session's ID. The field is `session_id` in general, `SessionID` in Go and C#, `sessionId` in Java and `sessionID` in PHP. Subscribing to session events is the other way to follow what the session does.

The opposite outcome is `deployment_run.failed`, sent when a scheduled run did not create a session. Fetch the deployment run in that case too, since it contains the error details. Only scheduled runs emit these events.